**Retrospective: a refusal handler that covered only one path on Claude Platform**

*Background.* A team shipped refusal handling for its interactive assistant by adding the client-side fallback middleware from a Claude SDK. On Claude Platform, client-side fallback takes the form of middleware in the SDKs; fallback means that another model takes over a request that Claude refused. The team then marked the work as finished for the whole product.

*Gap one: other surfaces.* The product also submitted batches and ran Managed Agents, and nobody had reviewed either. Refusals can show up in batches, threads, compaction and Managed Agents, and Claude Platform documents how a refusal appears in each of the four. The team had read none of those descriptions.

*Gap two: guessed detection logic.* The monitoring code identified refusals by a heuristic that an engineer had improvised. A Claude API refusal response has defined fields and documented timing for its arrival, so detection could have been written against those.

*Gap three: copied configuration.* A second service, written in another programming language, reused the first service's middleware setup line for line. The middleware has names and options in each SDK, and it differs by language, so the setup needed checking against the second SDK.

*Gap four: mixed-up mechanisms.* An internal note explained the middleware's retries by citing the rules of the `fallbacks` field. That field requests server-side fallback. The middleware is governed by separate retry rules.

*Actions.* The team listed every surface in use, rewrote detection around the defined refusal fields, verified the middleware per SDK, and corrected the note.